OffDeal is an AI-native investment bank serving businesses that make $1 to $20 million in annual profit, and it runs its deal work through Archie, an agent built on the Claude Agent SDK. Anthropic's case study of the firm says that, a year in, the new process was working. Businesses that historically couldn't attract investment banking coverage were getting the same rigor of process, from buyer sourcing to deal execution, that was once reserved for much larger transactions.